# Date arithmetic exercises for the Claude Enterprise Analytics API

Assume it is 10:00 UTC on March 12, 2026, and upstream data pipelines are running on time.

**Exercise 1. Which day can the skills endpoint return right now?**
Skills belongs to the engagement and adoption endpoints, along with user activity, summaries, projects, and connectors. Each returns a per-day snapshot that is typically ready by about 13:00–13:30 UTC the following day. At 10:00 UTC the March 11 snapshot is probably still pending, so the latest day is usually March 10, which is 2 days before the current UTC date. March 11 should follow that afternoon, or later if a pipeline runs late.

**Exercise 2. How far back can a backfill go?**
It can start at January 1, 2026. Data for December 31, 2025 and earlier is not available from this API.

**Exercise 3. A cost request sets `starting_at` to February 1 and omits `ending_at`. Where does the range end?**
The default is the earlier of the current time and 31 days after `starting_at`. Thirty-one days after February 1 is March 4, which precedes March 12. The range therefore ends on March 4 and includes more than February.

**Exercise 4. The same request starts on March 1 instead. What changes?**
Thirty-one days later is April 1, so the current time is earlier and becomes the end. The range can now extend past `data_refreshed_at`, the timestamp included in cost and usage responses. Data after that timestamp is incomplete, and data before it might be incomplete as well.

The cost and usage report endpoints in exercises 3 and 4 are legacy and remain supported. New integrations should use the Usage and Cost Analytics API.